**Employee training, assessments, inventory and company devices**

Every Anthropic employee receives security and privacy training once a year. The company also assesses its security regularly, manages a comprehensive inventory of its systems, and maintains policies for managing company devices securely. Together with other measures, these practices protect data from Claude Free, Pro and Max accounts, including their use of Claude Code. Anthropic places them under Organizational Security, the counterpart to its System Security measures.